Three developers at a meetup compare how their services should let Claude in. One has a notes app where every person sees only their own notes. Another has an internal parts catalog guarded by a single key. The third publishes tide tables that anyone may read.

An MCP (Model Context Protocol) server built for Claude has an option for each case. With OAuth 2.0, each user signs in with their own account, which matches the notes app. With a static credential, Claude sends the credential as a request header on every call, which matches the single-key catalog. A server can also use no authentication at all, which suits the open tide tables.

One caveat applies before any of them commits: some of the supported authentication types require contacting Anthropic to use, so each developer should check whether their chosen type is among those.